Turning on the `aiplatform.googleapis.com` service takes two commands from the Google Cloud SDK: one sets the project, and the next enables the API.

```bash
gcloud config set project YOUR-PROJECT-ID
gcloud services enable aiplatform.googleapis.com
```

Substitute the ID of the Google Cloud project for `YOUR-PROJECT-ID`. Running this pair is step 1 of Claude Code's manual setup for Google Cloud's Agent Platform (formerly Vertex AI), the environment-variable route meant for cases such as CI or a scripted enterprise rollout.